**I'm looking through admin settings and can't work out where to hook up our gateway for Claude Tag. Where is it, and can any admin do it?**

Open the admin settings sidebar, find **Claude Tag**, and choose **Federated agent access**. The direct address is https://claude.ai/admin-settings/claude-tag/federated-cloud-access. On that page, use the **Gateways** section to connect a gateway, meaning the service you run between Claude and your internal systems.

Not every admin can do it. Connecting a gateway requires either an organization Owner or an admin with full Claude Tag management permission. If you hold neither role, ask someone who does to make the connection.